**Q: I'm new to private equity operations and trying out the ai-readiness skill from Anthropic's private-equity plugin. I assumed the main thing holding our portfolio companies back is that the AI models aren't good enough yet. Does the skill see it that way?**

No, it points somewhere else. The ai-readiness skill, found in Anthropic's financial-services GitHub repository, holds that the binding constraint, meaning the limit that actually stops a project, is almost always data, not models. It gives a concrete test: if a portfolio company can't produce a clean customer list, AI isn't that company's first project, and a data cleanup is. The skill also tells Claude to "Say so plainly" when that is the finding. Data availability is one of the three gate questions the skill asks about every company, and a no marks the company Wait.